A retail chain's infrastructure lead, Callum, has 1,300 store networks to list as accepted addresses for his Claude Enterprise organization. He noticed that the request array allows 5000 items, and his fallback idea is one enormous block that covers everything.

Neither plan fits the Claude API's Replace IP Allowlist endpoint, `POST /v1/organizations/ip_allowlist`. Although `ip_ranges` has a `maxItems` of 5000, a request cannot grow the list past 1,000 ranges; trying returns 400 `ip_allowlist_too_many_ranges`. A newly added range can be no broader than `/8` in IPv4 or `/32` in IPv6, and a broader one returns 400 `ip_allowlist_range_too_broad`.

Callum needs to express his networks in 1,000 ranges or fewer, each new one within those breadth limits. The IP Allowlist API is in beta and requires the header `anthropic-beta: admin-ip-allowlist-2026-10-22`.